`Bearer ${ANTHROPIC_AUTH_TOKEN}` does not work as a header value for a remote MCP (Model Context Protocol) server in Claude Code. `ANTHROPIC_AUTH_TOKEN` is one of Claude Code's own credentials, and it reads as empty in a remote server's `url` and `headers`. The server therefore receives `Bearer ` with nothing after it and rejects the request, usually with a `401` status. Claude Code then reports the outcome as a failed connection to that server.